An invoice-extraction service for a freight broker has called the same Claude model since launch, and newer models have since appeared in the same tier. To save money, the team is looking one tier down at a smaller model.

They should check for an upgrade first. When a Claude API workload runs a model a generation or two behind the current one in its tier, the cheapest lever can be the model string itself. In Anthropic's published runs, the cheapest upgrade was often the new model at a lower effort setting, effort being the control that exchanges cost for intelligence.

The practical test is to run the current model of that tier on the broker's own invoices, at its default effort and at lower settings, and compare cost per completed task and accuracy with today's configuration. The saving is not guaranteed, so the measurement decides.